**The authorization server refused my agent's grant. I fixed the settings there and started a brand-new session, but it still fails. Shouldn't a new session retry from scratch?**

Not right away. With workload authorization grants (beta) in Claude Managed Agents, the ordinary way to retry a failed call is to send the session another message. A refusal adds a delay, though: once the authorization server rejects a grant, Anthropic backs off before sending the next one, and new sessions are subject to that backoff too.

If you don't want to wait, replace the `wag` credential, which gets a new token requested immediately. Note its current values first, then archive or delete it and create a new one.